**Q: I assumed the category trust weights in the Brand Voice plugin's discover-brand skill are fixed, with CONVERSATIONAL always at 0.6. Correct?**

Not quite. 0.6 is only the default. A trust weight is the multiplier that Tribe AI's Brand Voice plugin for Claude Cowork applies to a composite score according to category, and the discover-brand skill swaps in adapted values under adaptive scoring. That mode is used only when no AUTHORITATIVE sources (official brand documentation) are found.

| Category | Default Weight | Adapted Weight |
|---|---|---|
| AUTHORITATIVE | 1.0 | 1.0 |
| OPERATIONAL | 0.8 | 0.9 |
| CONVERSATIONAL | 0.6 | 0.85 |
| CONTEXTUAL | 0.3 | 0.4 |
| STALE | 0.1 | 0.2 |

CONVERSATIONAL gets the largest increase, from 0.6 to 0.85. AUTHORITATIVE is the only category that doesn't move.